`/release-notes` is a slash command, typed into the Claude Code prompt, that was added in version 0.2.37 on April 2, 2025. It let users view the release notes for Claude Code at any time. The release that introduced it also allowed `claude config add` and `claude config remove` to accept multiple values.

```
/release-notes
```